Tool-use tracing in Claude's OpenTelemetry support is divided by where each tool executes. API tracing records the tools that the Claude API runs, which are server tools and MCP connector tools. SDK tracing, done by the Anthropic SDK, records client tools run by the tool runner and tools in a self-hosted sandbox. Neither option covers the other's two categories, so recording all four kinds of tool requires SDK tracing and API tracing together.